**`client.beta.sessions.events.tool_runner()`**

`client.beta.sessions.events.tool_runner()` is the Python form of the session tool runner for Claude Managed Agents self-hosted sandboxes, a beta feature. TypeScript has `client.beta.sessions.events.toolRunner()`, and Go has `client.Beta.Sessions.Events.NewToolRunner()`. It runs tool calls for a single session. It takes a tool list as `tools` (Go: `Tools`). It also accepts `max_concurrent_calls` (TypeScript: `maxConcurrentCalls`; Go: `MaxConcurrentCalls`), the same option that `EnvironmentWorker` has, which sets how many tool calls of a session can run at the same time.